Once a developer can measure a Claude-powered app, the question shifts from how to score it to how to move the score. Building the eval (the means of measurement) is the earlier job and is taken as finished. The stage that follows, in which the app is changed and re-run against that fixed eval to move a number, is hill-climbing, which `/claude-api hillclimb` guides.